The Site Ranking service of the Medidata connector in Claude accepts inputs about a planned trial, such as its phase and indication, and ranks sites by predicted enrollment rate. The ranking informs site selection strategy for a disease area of interest or for a specific planned study. After receiving the predicted sites, users can ask Claude to analyze them more deeply. The service is limited to subscribed customers of Medidata's Intelligent Trials/Study Feasibility application, and subscription access must match any queries.